# Troubleshooting Claude Code hooks with the checks added in 2.1.359

Hooks are commands or HTTP calls that Claude Code runs at events such as `PreToolUse`. Claude Code 2.1.359 (January 5, 2027) added several messages about them. Run `claude --version` to confirm that your installation is recent enough to show these messages.

**A hook's matcher names a tool that no longer exists.** Run `/status`. The release added a warning there for hooks whose matcher names only `MultiEdit`, a tool that has been removed. Update the matcher so that it names tools that still exist.

**A file called `nul` turns up on Windows.** Run `claude doctor`. On Windows, the release added a warning that explains a stray file named `nul` left by a hook or a status line, so those two are the places to inspect.

**A `claude -p` run can't reach a hook on your own machine.** Read stderr. The release added a warning on stderr for the case where `claude -p` can't reach an HTTP hook on localhost that skips your proxy. A script that throws stderr away will lose this message.

**A plugin's hook calls `npx` with no exact version.** Run `claude plugin validate`. The release added a note for hooks that run `npx` without an exact version, which points you to the command to pin.

**A mod needs a hook only some of the time.** The release added support for mods calling `on()` from any hook. A mod can therefore add a hook only once it is needed.